# Troubleshooting: a workspace or member that no admin remembers adding

**Symptom.** An organization has a workspace that nobody recalls creating, or a workspace contains a member whom nobody recalls adding.

**Likely cause.** Signing in to Claude Code can trigger both events automatically. The Claude Compliance API activity feed, `GET /v1/compliance/activities`, marks those cases with a field named `source`.

**Check the workspace.** Filter with `activity_types[]` set to `platform_workspace_created` and find the activity whose `workspace_id` matches. A `source` of `claude_code_sign_in` shows that the actor's Claude Code sign-in created the workspace automatically. A workspace created any other way has no `source` value, although the schema also lists `unspecified` among the field's values.

**Check the member.** Filter on `platform_workspace_member_added` and match both `workspace_id` and `user_id`, the tagged ID of the person added. Here `claude_code_sign_in` in `source` means the member was added automatically on signing in to Claude Code. If the field is absent, the addition happened another way, and the activity's `actor` is the next field to read.

**The member was removed earlier.** Look for `platform_workspace_member_removed` with the same `user_id` and `workspace_id`. That activity records the removal, and the optional `created_at` field, where present, lets you order it against any additions for that person.

**Extra entries that changed nothing.** The feed also logs reads of workspace membership. A `platform_workspace_member_viewed` activity says that a single member, identified by `user_id` within `workspace_id`, was viewed. A `platform_workspace_members_listed` activity says that the members of the workspace in `workspace_id` were listed. Neither type records an addition or a removal, so leave them out of the filter when tracing how someone joined.